Marisol edits a trade newsletter. Her recurring job in Claude Desktop used to stop and ask before rewriting drafts. After her publisher migrated from a cloud provider to Claude Enterprise and the job moved to the cloud, drafts started changing with no prompt at all, and she went looking for a setting to bring the prompts back.

The permission mode won't do it. A run of a scheduled task that Claude Desktop moved to the Claude Enterprise cloud reads files, changes them and runs commands on them in the task's folders without waiting for anyone's approval, whatever the task's permission mode is. Deletion is the one action that still waits: a run deletes files in those folders only after a person approves. Marisol should expect edits to land unattended and deletions to pause for her.